**We're halfway through a long Managed Agents session and the agent needs one more site. I thought domain lists were locked in at session creation. Must I start over?**

There's no need to restart. Claude Managed Agents (beta) lets you change `allowed_domains` (the only hosts a tool can reach) or `blocked_domains` (hosts it cannot reach) on an existing session. Wait until the session is idle, then update the session's tools with the revised lists on the `web_search` or `web_fetch` entry. The revised lists govern the remainder of that session.

The API validates these settings on a session update that supplies `tools`, so the usual rules hold: only one of the two lists per entry, with 1 to 64 domains in it.